Victor heads a marketing department and has two separate wishes for Claude Cowork. He wants everyone to produce the launch brief to the same standard as his best strategist. He also wants to hand new product marketers one complete setup for their job, without a list of pieces to add one by one.

Two features answer these wishes. For the launch brief, he needs a skill, a reusable playbook stored as a folder of files. Skills package a specific workflow so that anyone on the team can run it and get the same quality result.

For the full job setup, he needs a plugin. A plugin bundles several skills and connectors into one installable package built around a job, so the launch brief skill could be one of several inside it.